A small investor in rental houses is comparing several American cities and wants market figures available inside Claude, instead of copying numbers from one browser tab to another. She looks in the Claude marketplace, where plugins that add capabilities to Claude are listed.

One listing there matches her need. Fragua Data USA is a plugin that provides U.S. real estate market data from Fragua by Atlas Real Estate Analytics. The data comes from that provider, and the listing describes its scope as the U.S. market, which covers the country where she is shopping.

To get it, she opens the listing at https://claude.com/marketplace/plugins/fragua-data-usa and selects the "Add to Claude" link, which opens in a new tab.